How long does a developer have to rescue files after bringing an agent back? The question comes from a bike-share operator whose maintenance-report agent was halted for nine days on a Docker Compose stack with default settings. The plan was to restart the stack, switch the agent on, and copy the reports sometime that afternoon.

That plan is risky. On a Docker Compose deployment of self-hosted Claude Managed Agents, idle time can keep counting during a pause. The next check after the unpause can delete a `/workspace` volume that is past the idle limit, and checks happen hourly or at a restart. Nine days exceeds the 7-day default of `CMA_SANDBOX_WORKSPACE_KEEP`.

The safe moves come before the unpause. The developer can mount the volume `<project>-ws-<session-id>` read-only and copy it with `tar`, or an administrator can reset each session's idle time with a no-change update request.